**Frequency limits on the spinner tip and session-start notification**

The spinner tip and the session-start notification are two places where Claude Code suggests a marketplace plugin whose relevance signals match the session, and they share their limits. Counted together, they show a given plugin no more than once every three sessions. After the pair has shown that plugin two times in total, the session-start notification stops appearing for it. Installing the plugin ends both kinds of suggestion.